The Claude collection is a section of the Claude Help Center at support.claude.com. It covers getting started with Claude across everyday conversations, projects, and files. The collection holds 97 articles, grouped into seven smaller collections: Get started with Claude, Account management, Conversation management, Features and capabilities, Personalization and settings, Troubleshooting, and Usage and limits. Features and capabilities is the largest of these groups, with 44 articles.